**Q: I thought `file_exists` simply checks whether a file is on disk when the run ends. In my Claude Code plugin eval the file is there, Claude edited it, and the grader fails anyway. Why?**

The `file_exists` grader in `claude plugin eval` is narrower than that. It counts only files created during the run, passing when a file Claude created matches its `path` glob. A file that the case's scaffold created, or one that Claude only edited, is invisible to it.

For a file like yours there are two alternatives. You can grade the contents by setting a grader's `target` or `focus` to `{ source: file, path: <path> }`. Or you can use a `tool_used` grader on `Edit`, which passes based on the number of calls Claude made to that tool.